**I assumed the issuer URL for GCP federation with the Claude API would contain my project ID. What goes in that field, and what about `jwks`?**

No project ID is involved. Identity tokens that Google signs for an attached service account have the issuer `https://accounts.google.com`, and that is the `issuer_url` to register with Anthropic for Workload Identity Federation. For `jwks`, choose discovery mode. Google publishes its OpenID Connect (OIDC) discovery document publicly, so Anthropic can validate the tokens through standard discovery with no extra Google Cloud configuration.

```json
{
  "name": "gcp",
  "issuer_url": "https://accounts.google.com",
  "jwks": { "type": "discovery" }
}
```

`gcp` is the example name. The same values apply whether you type them into the Claude Console wizard or send them to the Admin API.